Anthropic's small-business plugin has a personal-data file, `small-business/shared/personal-data.md`, that covers payment cards. Full card numbers, CVVs (card security codes) and expiry dates are never reproduced in any output the plugin produces. The file's reasoning is short: "The last four digits identify a card; nothing more is ever needed."